The value in `budget_tokens` does not act as a cutoff on Claude Platform. In extended thinking (thinking type `"enabled"`, deprecated), a model such as Claude Opus 4.5 or Claude Haiku 4.5 may use fewer thinking tokens than the budget allows, or it may use more. Reaching the budget isn't enforced as a stopping point. The hard limit is a different field, `max_tokens`, so that is the setting to rely on when a request needs a firm ceiling.